**`C`, `G` and `T` prefixes in Claude Tag setting origins**

A value beginning with `T`, like `T0123ABCD`, is Slack's identifier for the workspace a channel is in, while one beginning with `C` or `G`, like `C0456EFGH`, is Slack's identifier for the channel itself. The Anthropic Terraform provider returns this pair as the read-only strings `workspace_id` and `channel_id`. Within the `anthropic_beta_claude_tag_slack_channels` data source, whose `items.sources` attribute reports the settings level of each setting, the two strings make up the nested object `slack_grid_channel.slack`.

```
items.sources.guest_policy.slack_grid_channel.slack
  channel_id     (String)  starts with C or G
  workspace_id   (String)  starts with T
```